# A pairing session: two Claude models on Amazon Bedrock in one Rust project

Mira and Dev are writing a tool with the Claude API Rust SDK (in beta) that compares answers from Claude Opus 5.6 and a Claude 4.6 model, both on Amazon Bedrock.

**Dev:** The crate is installed. Where is the Bedrock client?

**Mira:** Behind a Cargo feature. Each supported cloud platform has one, along with a dedicated client inside `anthropic::platforms`. Run `cargo add anthropic --features bedrock`.

**Dev:** Done. This gives me a Bedrock Mantle client in the region we use:

```rust
let client = anthropic::platforms::bedrock_mantle::ClientBuilder::from_env()
    .region("us-east-1")
    .build()?;
```

**Mira:** The construction is correct, but that client won't do for Claude Opus 5.6. The SDK has two Bedrock modules, `bedrock_mantle` and `bedrock`. Claude Opus 5.6 is served on `bedrock-runtime` only, and models in that position require `bedrock`. The file `src/platforms/<module>/mod.rs` in the crate shows how each module is set up.

**Dev:** For the Claude 4.6 model, should I pin an earlier version of the crate?

**Mira:** There isn't an older Rust release to pin for that. Claude 4.6 and earlier models on Bedrock are handled by adding a version header to the call: `.header("anthropic-version", "bedrock-2023-05-31")`.

**Dev:** Is the value the same if the call goes through the Mantle client I just built?

**Mira:** No. With `bedrock_mantle`, the header name stays `anthropic-version` and the value becomes `"2023-06-01"`.